**Q: Finance noticed our report-summarizing pipeline got pricier after we moved from Opus 5.5 to Opus 5.6. Is there a known cause, and how much could we claw back?**

One known possibility is extra reading. On some tasks with search or document tools, Claude Opus 5.6 can read more than Claude Opus 5.5 does, sometimes more than the task needs.

If your logs show that, try a system prompt opening that tells the model to keep tool outputs small, search narrowly, and widen only when the first look misses. In Anthropic's testing, such text reduced needless research and cut cost by 10–33 percent on document and research tasks.

There are two caveats. Scores on web research and workflow evaluations dropped slightly, so measure quality yourself. The text also isn't recommended for coding.